An accountant reviewing an agent-written company summary asks a familiar question: where did these sales and profitability figures come from, and do they add up? In the Research Desk, Anthropic's workshop sample of an equity research desk in the anthropics/cwc-workshops repository, the filing-analysis rubric addresses this through its "Numbers are grounded" criterion. The rubric grades each filing analyst agent, which produces a JSON scorecard for one ticker.

Under this criterion, revenue, growth and margin figures must come from the company's most recent 10-K or 10-Q filing with the SEC. Three scorecard fields identify that filing: `filing_form`, `fiscal_period` and `filing_date`. The figures also have to be consistent with each other, and computed figures, meaning growth and margins, must be arithmetically plausible given the reported values. The accountant can read those three fields, open the filing they name and compare the numbers.